**Seeing auto-denied tool calls when no `canUseTool` is supplied**

A session started with `-p`, or through `query()` with no `canUseTool`, is a bare headless session, and a tool call in it may be auto-denied. Release 0.3.223 of the Claude Agent SDK for TypeScript made those denials visible by emitting a stream event when one happens. Consumers who want to observe them should watch the stream for `system/permission_denied`.